**Why the proposed follow-up comes and goes**

A mobile developer named Tomás likes the follow-up that Claude Code offers after a reply, but on some turns nothing appears, and he suspects a bug.

These follow-ups are Claude Code's prompt suggestions, and Claude Code deliberately skips individual ones. The situations include these:

* The prompt cache is cold, in which case skipping avoids unnecessary cost.
* The conversation has just finished its first turn, in some sessions.
* The previous response ended in an error.
* The session is in plan mode.
* The session belongs to a teammate in an agent team, where suggestions are skipped by default. The lead's session does show them.
* The account is close to or at its usage limit.

Tomás realizes that the gaps match the stretches he spends in plan mode outlining new screens, and the turns after a response failed.